**I'm an admin who is new to this, and I'd like to try the HIPAA setting in Claude for a week to see what changes. I assume I can just switch it back off afterward, right?**

No. Once enabled, the HIPAA configuration for a Claude organization can't be turned off, so a one-week trial followed by a reversal isn't possible. Anthropic's self-serve flow has an eligible admin do three things in one pass: review and accept the Business Associate Agreement (BAA), download the implementation guide, and enable the HIPAA configuration. The last step is the permanent one. The flow is available in Claude Enterprise and the Claude Platform (API), and since some features fall outside its coverage, the lists in the Help Center and the API docs are worth reading before you enable it.